Switching Claude models is best done at the boundary between conversations. Inside a conversation the switch cold-starts the prompt cache. Where the new model cannot read the thinking blocks produced by the old one, the conversation also runs on without that reasoning. The same two costs attach to any multi-model design that routes a single conversation between models, so such a design inherits them.